**Which page type an organization list returns in Go**

Listing organization resources with the Anthropic Go SDK does not always yield the same page type, so a variable declared for one list may not fit another. Invites and users come back in a `pagination.Page`. Federation rules, the workspaces of a federation rule, service accounts, and the workspaces of a service account come back in a `pagination.PageCursor`.

```go
var users *pagination.Page[anthropic.OrganizationUser]
users, err = client.Organization.Users.List(ctx, userQuery) // anthropic.OrganizationUserListParams

var accounts *pagination.PageCursor[anthropic.ServiceAccount]
accounts, err = client.Organization.ServiceAccounts.List(ctx, accountQuery) // anthropic.OrganizationServiceAccountListParams
```